**Troubleshooting: Claude OpenTelemetry spans are missing, detached or duplicated**

These entries apply to the beta OpenTelemetry tracing for the Claude API, where the Claude SDK emits spans in your process and the API sends its own spans to a telemetry destination registered in the Console. The `traceparent` header that the SDK puts on each request joins the two.

**Some requests have no API spans.** Check your sampler. When it drops a trace, the sampled bit in `traceparent` is off, and the API emits nothing for that request. The number of API spans you receive therefore follows your own sampling decisions.

**API spans arrive but are not attached to your trace.** The request probably carried no `traceparent` header. The API still produces spans for such a request, and they start a new trace instead of joining an existing one.

**The same API span appears twice.** Delivery is at least once. Deduplicate on trace ID plus span ID.

**Span totals disagree with accounting figures.** Duplicates inflate the totals, while unsampled traces and a disabled destination shrink them. The API disables a destination that redirects, resolves to a private IP, or fails for 24 hours straight. For these reasons spans are not a billing record. Use the Usage and Cost API for accounting and reconcile span-based cost views with it.

**A Python notebook stopped producing SDK spans.** Look for an earlier run of this line, where `provider` is the registered tracer provider:

```python
provider.shutdown()
```

The call flushes the OTLP batch processor if one was added, and it also ends tracing for that kernel. Restart the kernel before re-running traced cells.